**`dontAsk` mode on an agent team lead**

`dontAsk` mode is not passed from the lead of a Claude Code agent team to new teammates. Teammates normally start with the lead's permission mode, but under a `dontAsk` lead they start in Manual mode. For a split-pane teammate, one with its own pane, whose lead is in Manual or `dontAsk` mode, starting in Manual requires Claude Code v2.1.317 or later. The lead is the main session that spawns teammates, and agent teams are experimental, enabled with `CLAUDE_CODE_EXPERIMENTAL_AGENT_TEAMS=1`.